**`search_result`: user-side content only**

The `search_result` content block of the Claude Messages API carries text, a source and a title that Claude can cite. It has two valid positions, and both are inside a message whose `role` is `user`: directly in the message's content, or nested in a `tool_result` block that answers a tool call. Putting one in an assistant message gets it rejected. Managed Agents narrows this further and accepts `search_result` blocks only in tool results, such as a `user.custom_tool_result` event, and not in `user.message` events.